# Questions and answers on running Claude prompt caching

**Do I have to place cache breakpoints by hand?**

No. Automatic caching in the Claude API positions the breakpoints, which mark what gets cached. For code that already calls the API, Claude Code includes the Claude API skill, and this single prompt asks it to add caching:

```text
/claude-api add prompt caching to this integration
```

**What can break the cache once it works?**

The cache needs a byte-exact match on the request prefix, which runs from tools to the system prompt to messages. Anything altered in that sequence invalidates what comes later. Changing settings such as `effort` or `speed` invalidates the cache too.

**Does it matter when I make an invalidating change?**

It did in Anthropic's measurements on an earlier Claude model, one without the prefix check that some models run. Long issue-triage sessions switched effort and added one tool. A session cost $0.75 USD when both changes came on the first request after a compaction, the step that keeps a long loop from carrying its whole history forward. It cost $0.92 USD when they came on the request that triggered the compaction and $0.95 USD when they came mid-session. Accuracy differences were within run-to-run noise. On models that run the prefix check, editing `tools` can return a 400 error, so the tool is added in a message (beta) where the platform supports it.

**How do I verify the cache after such a change?**

Look at your cache reads and confirm that they have not fallen. When they have, cache diagnostics identifies where the prefix diverged.